Having information in one place, instead of hunting for separate pieces all over, is the benefit that one Baton Rouge, Louisiana, company credits to Claude's integrations. Staff there use Slack to talk to Claude, which also integrates with Intuit QuickBooks. The company is Premier Geotech and Testing, and its Director of Operations, Kati Jo Hodges, gave this account on the first leg of Anthropic's Claude SMB Tour.